**Q: Permission models vs. privilege scoping. Difference?**

Anthropic's guide "Zero Trust for AI agents" separates them by what they decide. A permission model defines what an agent can do. Privilege scoping determines when those permissions apply and how long they last. The timing matters because static permissions granted at deployment remain active indefinitely, which creates persistent exposure. Dynamic privilege scoping grants access only when it is needed and revokes it automatically. According to the guide, this limits both the blast radius of a compromise and the exposure windows during which the access exists.